**Code review: a Claude API bash tool definition in Python**

A pull request adds shell access to an agent built with the Anthropic Python SDK. It uses the bash tool, through which Claude requests commands that the application runs. The author submitted this definition:

```python
tools = [{
    "type": "bash_20250124",
    "name": "shell",
    "input_schema": {},  # TODO: describe the inputs
}]
```

**Comment 1: the version is right.** `bash_20250124` is the current version of the bash tool, so `type` can stay.

**Comment 2: rename the tool.** Both `type` and `name` are required, and the only permitted value for `name` is `bash`. The value `shell` has to go.

**Comment 3: delete `input_schema` and the TODO.** This tool takes no schema from the developer. Its input schema is part of Claude's model and is closed to modification, so there is nothing to fill in. The corrected line, ready for `client.messages.create`, is:

```python
tools = [{"type": "bash_20250124", "name": "bash"}]
```

**Comment 4: the handler should cover both input fields.** The pull request description says the handler reads only `command`, the bash command to run. Claude can set a second field, the optional `restart`, which is `true` when the session should be restarted. `command` is required except when `restart` is used, so an input can look like this and contain no command at all:

```json
{
  "restart": true
}
```

Check for `restart` before reading `command`. On a restart, kill the shell process, launch a replacement, and answer with a `tool_result` block confirming that the restart took place.